**The `planning_text` argument of `get_test_data`**

`planning_text` is the third argument of `get_test_data`, the Python helper in the Claude Cookbook notebook "Generate synthetic test data for your prompt template". It holds the plan Claude wrote about what realistic variable values should look like. When you pass a plan in, the helper appends it to the prompt and instructs Claude to follow that plan rather than compose another one. Because you can edit the string before passing it back, this argument is how you steer the generated test cases.

```python
result = get_test_data(prompt_template, USER_EXAMPLES, planning_text)
```